**We may run on several clouds. Is retrieving a Claude skill version limited to api.anthropic.com, or what would change elsewhere?**

Get Skill Version works on four platforms. All end the URL with `/v1/skills/{skill_id}/versions/{version}`, and only the base URL and authentication vary:

- The Claude API uses `https://api.anthropic.com` with `Authorization: Bearer $ANTHROPIC_API_KEY`.
- Claude Platform on AWS uses `https://aws-external-anthropic.$AWS_REGION.api.aws` with SigV4 signing, plus `x-amz-security-token` and `anthropic-workspace-id` headers.
- Google Cloud (Anthropic managed) uses `https://claude.googleapis.com/v1/projects/$ANTHROPIC_GOOGLE_CLOUD_PROJECT/locations/global/workspaces/$ANTHROPIC_GOOGLE_CLOUD_WORKSPACE_ID/invoke` with a bearer token from `gcloud auth application-default print-access-token`.
- Microsoft Foundry uses `https://$ANTHROPIC_FOUNDRY_RESOURCE.services.ai.azure.com/anthropic` with an `api-key` header.

Your client can build the path suffix once and swap the base URL and credentials for each platform.